**HTTP 402 from the Claude API**

Status 402 carries the type `billing_error`, the Claude API's way of reporting an issue with your billing or payment information. The place to look depends on how you access Claude. Payment details are normally reviewed in the Claude Console at https://platform.claude.com. If you use Claude Platform on AWS, review them in AWS Marketplace instead.